A small landlord has been sued over a deposit and cannot afford a lawyer. He needs to know when his response is due and what to do next. The Courtroom5 MCP connector, which links Claude to Courtroom5's tools, provides legal guidance to the roughly 80% of civil litigants who appear in court without an attorney. It offers jurisdiction-aware case intake, deadline calculation, and next-step guidance across all 50 states. In Anthropic's "Claude for the legal industry" announcement, Courtroom5 CEO and co-founder Sonja Ebron put the need this way: "Most people don't know they have legal rights until it's too late to use them. Claude can now meet them where they are — in the moment they're scared and searching for answers."